**Users of our PHP dashboard generate a report and ask Claude about it that same day. How do we upload the string so it expires after 24 hours?**

Wrap the string with `FileParam::fromString()` and pass `expiresInSeconds: 86400`, which is one day in seconds, to the Files API upload in the Anthropic PHP SDK (0.43.0 or later, no beta header):

```php
use Anthropic\Core\FileParam;

$temporary = $client->files->upload(
    file: FileParam::fromString($content, 'report.txt', contentType: 'text/plain'),
    expiresInSeconds: 86400,
);
```

The clock starts at the upload, and the expiry can't be changed afterward. Once the day has passed, any message that references `$temporary->id` fails, so a user who comes back later needs a fresh upload. Expiry also isn't a guarantee of deletion.